Anthropic's data retention practices govern the requests that a Claude-made iOS Home Screen widget has already sent to Claude. Those requests include safety checks, which Claude can run on a widget's actions. They are kept under those practices even after the widget is deleted. Widgets made with Claude for iPhone and iPad are in beta on the Pro, Max, and Ultra plans.